`budget` on `client.beta.sessions.create` gives a Claude Managed Agents session a known spending ceiling, which matters when the agent has an advisor, a more capable model consulted mid-turn. Advisor tokens bill on top of the working model's tokens. No per-consultation cap exists, and consultation spend is bounded only by the consulting turn. With a budget, an over-eager escalation habit pauses at the ceiling. In this Python SDK example, `designer` is an existing agent, `env` is an existing environment, and the amount is in cents, so `"500"` is $5:

```python
session = client.beta.sessions.create(
    agent=designer.id,
    environment_id=env.id,
    budget={"type": "limit", "max_list_cost": {"currency": "USD", "amount": "500"}},
    betas=["managed-agents-2026-04-01"],
)
```